**Q: We have no patent lawyer at all. Where does the ip-legal plugin say to start looking?**

The `/ip-legal:fto-triage` skill, the freedom-to-operate triage in Anthropic's claude-for-legal ip-legal plugin, names a professional regulator's referral service as a starting point for non-lawyer users. Which body that is depends on where you are:

- In the US, it is the state bar.
- In England & Wales, it is the SRA or the Bar Standards Board.
- In Scotland, Northern Ireland, Ireland, Canada or Australia, it is the Law Society.
- Elsewhere, it is your jurisdiction's equivalent.

Whichever service you contact, the skill advises specifically asking for registered patent counsel.